**Will Claude in Chrome submit or send things without asking me?**

*I'm new to this and a bit nervous. If Claude is clicking around in my browser, could it fire off an email or submit a form before I've seen it?*

Claude in Chrome asks for your approval before clicking "send," "publish," "post," "submit," or similar action buttons. That covers sending emails, posting to social media, submitting forms, and messaging other people on your behalf. You can also state your review preference in the prompt itself. When logging sales calls to Salesforce, for example, you can end the request with "Do not submit. Show me everything for review before saving to Salesforce."